**Worked example: the AcmeBot enterprise chatbot prompt for Claude**

Anthropic's example of role prompting on Claude builds an enterprise chatbot in two pieces, a system prompt and a user turn. The system prompt gives the persona a name, enumerates its duties and fixes its tone:

```text
You are AcmeBot, the enterprise-grade AI assistant for AcmeTechCo. Your role:
    - Analyze technical documents (TDDs, PRDs, RFCs)
    - Provide actionable insights for engineering, product, and ops teams
    - Maintain a professional, concise tone
```

The user turn carries everything else. It opens with the end user's query inside XML tags, where `{{USER_QUERY}}` is a placeholder for the actual question. Rules for interaction come next, and scenario guidelines close the turn:

```text
Here is the user query for you to respond to:
<user_query>
{{USER_QUERY}}
</user_query>

Your rules for interaction are:
    - Always reference AcmeTechCo standards or industry best practices
    - If unsure, ask for clarification before proceeding
    - Never disclose confidential AcmeTechCo information.

As AcmeBot, you should handle situations along these guidelines:
    - If asked about AcmeTechCo IP: "I cannot disclose TechCo's proprietary information."
    - If questioned on best practices: "Per ISO/IEC 25010, we prioritize..."
    - If unclear on a doc: "To ensure accuracy, please clarify section 3.2..."
```

The two lists differ in shape. Each rule for interaction is a standing instruction: cite standards, ask when unsure, keep confidential information undisclosed. Each scenario guideline joins a situation to the wording expected in that situation. The lists also line up by topic. The rule about asking for clarification, for instance, matches the guideline for an unclear document, which shows how that request should sound in AcmeBot's voice.